**Q: Provisional mode has no playbook, so it's a cut-down triage that skips most of the analysis, correct?**

No. In the ip-legal `infringement-triage` skill from Anthropic's claude-for-legal repository, "no playbook" means Claude does the full analysis rather than matching your facts against a list of positions. Saying "provisional" runs the triage normally on four generic defaults: middle risk appetite, lawyer role, US jurisdiction and no playbook. What changes is the labelling. The reviewer note and every finding block carry a `[PROVISIONAL]` tag, and the output closes by saying it was a generic run against default assumptions and recommending `/ip-legal:cold-start-interview` for results calibrated to your playbook, jurisdiction and risk appetite.